**Q: NDA came back YELLOW from triage-nda. What happens next?**

It goes to counsel. In the `triage-nda` skill, part of Anthropic's legal plugin in the knowledge-work-plugins repository, YELLOW is the middle of three classifications, between GREEN (standard approval) and RED (full legal review). It covers NDAs that have one or more issues but are not fundamentally problematic. For these, the skill tells Claude to flag the specific issues for counsel review. The skill notes that counsel can likely resolve them with minor redlines in a single review pass.